Switching a Claude Sonnet 5 integration from the Claude API to Microsoft Foundry leaves the model name untouched. The same holds for a switch to Claude Platform on AWS, or to either form of Claude Models on Google Cloud, whether Google managed or Anthropic managed. All five of these platforms select the model with one unprefixed value, `claude-sonnet-5`. Only the two Amazon Bedrock options name this model differently.